# Timeline of decisions cited in Steps 5 and 6 of /claim-chart

The `/claim-chart` skill in the litigation-legal plugin of Anthropic's claude-for-legal repository attaches case citations to the issues it tells Claude to flag on patent claim charts. Here are most of them by year, with the use the skill makes of each.

- **1966:** *Graham v. John Deere Co.*, 383 U.S. 1, supports the secondary considerations in obviousness: commercial success, long-felt need, failure of others, industry praise and copying.
- **2011:** *Global-Tech Appliances, Inc. v. SEB S.A.*, 563 U.S. 754, is cited for induced infringement under §271(b). *Microsoft Corp. v. i4i Ltd. P'ship*, 564 U.S. 91, supplies the clear-and-convincing standard for invalidity, which the chart must state because prima facie in a chart is not proof at trial.
- **2012:** *Mayo Collaborative Servs. v. Prometheus Labs., Inc.*, 566 U.S. 66, backs the §101 flag.
- **2014:** *Alice Corp. Pty. Ltd. v. CLS Bank Int'l*, 573 U.S. 208, joins *Mayo* on §101. *Nautilus, Inc. v. Biosig Instruments, Inc.*, 572 U.S. 898, covers §112 ¶ 2 definiteness.
- **2015:** *Commil USA, LLC v. Cisco Systems, Inc.*, 575 U.S. 632, is the other inducement citation. *Akamai Techs., Inc. v. Limelight Networks, Inc.*, 797 F.3d 1020 (Fed. Cir.) (en banc), gives the directs/controls test for divided or joint infringement under §271(a).
- **2016:** *Halo Elecs., Inc. v. Pulse Elecs., Inc.*, 579 U.S. 93, is cited for willfulness, alongside treble damages under §284.
- **2023:** *Amgen Inc. v. Sanofi*, 598 U.S. 594, accompanies §112 ¶ 1, written description and enablement.

Two invalidity-mode flags carry no case citation: §112 ¶ 6 means-plus-function structure, and unenforceability (inequitable conduct, prosecution laches, assignor/licensee estoppel), whose grounds are attorney-only flags.